Before retiring an old certificate entry, a developer at a bicycle-sharing operator wants to confirm which certificate authority (CA) her deployment relies on. Claude queries the operator's dock-availability MCP server through an MCP tunnel in Claude Enterprise, and the tunnel stack there runs a release older than 3.0.0.

On a release before 3.0.0, she gets the CA fingerprint by asking her Anthropic account team for it. The fingerprint is the value that shows which CA under **Certificates** on the tunnel's page belongs to an install. Until the account team supplies it, she revokes no certificate at all.

The reason to wait is the effect of a wrong choice. Once a CA is revoked, requests fail immediately on any install that still uses it, and they stay failed until an Owner (Owner or Primary Owner) adds the CA again or she replaces it.